A game studio's tools programmer, Tomás, rewrote an asset loader last week. His lead has asked whether the new version is really faster and, if it isn't, where the time goes. He needs measurements, a picture of which functions use up the running time, and a side-by-side view.

The CodSpeed plugin in the Claude marketplace covers these three needs, according to its listing. The listing says users can "Dive into benchmarking results, flamegraphs, and performance comparisons." Benchmarking results are measurements of how code performs under test. A flamegraph is a chart showing where a program spends its time across function calls. Performance comparisons set one result against another. For Tomás, the results and comparisons speak to whether the rewrite helped, and the flamegraphs speak to where the time is spent. The plugin, made by CodSpeed, is listed at claude.com/marketplace/plugins/codspeed.